**Adding an instruction while keeping the cache hit**

To give Claude a new system-level instruction mid-session without losing a cache hit, leave everything up to the cache breakpoint alone and add the instruction later in the prompt:

```json
[
  {
    "role": "user",
    "content": [
      {
        "type": "text",
        "text": "Fix the failing test.",
        "cache_control": { "type": "ephemeral" }
      }
    ]
  },
  { "role": "system", "content": "Request independent reads in one turn." }
]
```

Content after the breakpoint doesn't alter the prefix hash. Here `cache_control` sits in the message history, but the end of the tool definitions or of the top-level `system` field also works, whichever is the last stable block. The appended entry is a mid-conversation system message, supported by the Claude Messages API on models such as Claude Opus 5.6.